Exit status `0` from one specific container is a precondition for the server of self-hosted Claude Managed Agents to start under Docker Compose, the stack intended for development on one machine. That container has a single, one-time job, which is to create the tables in the stack's PostgreSQL database. Until it has ended with status `0`, the server does not start. The container is named `migrate`, and you can read what it did with `docker compose logs migrate`.